**Custom sandbox image: does it need attention when upgrading?**

*Hi all! We run self-hosted Claude Managed Agents on Kubernetes with our own Dockerfile for the sandbox image. Our Dockerfile hasn't changed in a while, so can I skip it for the next release?*

Don't skip it. Running an outdated sandbox image can leave sessions lacking features, or sessions can fail to start. At every upgrade, take two steps while the old release is still running:

1. Compare your Dockerfile with `kubernetes/sandbox/Dockerfile` in the new release's archive.
2. Rebuild your own sandbox image and push it.

The comparison shows you how the new release's Dockerfile differs from yours before you rebuild. This step applies to Kubernetes deployments that use their own sandbox image.